**Q: Quick way to tell whether Claude Code can reach my MCP server?**

Run this from the project folder where you registered the server:

```bash
claude mcp list
```

The command does more than print names. Claude Code connects to every listed MCP server to check its health, and a working one is marked as connected:

```text
Checking MCP server health…

quickstart: http://localhost:3000/mcp (HTTP) - ✔ Connected
```

Each line gives the name you registered, the URL and the transport. When a server on your own machine shows an error in place of `✔ Connected`, check that its process is still running. For a JavaScript server started with `node server.mjs`, look at the terminal where you launched it.